**The SDK poller: what it does and what it leaves to you**

The SDK poller for self-hosted Claude Managed Agents (beta) polls the work queue and hands your code each session it claims. It does not start a sandbox, so that step is yours to write. Use it in place of `ant beta:worker poll --on-work` when your own program should claim the work. Three SDKs provide it:

- Python: `client.beta.environments.work.poller()`
- TypeScript: `new WorkPoller()`
- Go: `environments.NewWorkPoller()`